How can an admin tell that a Google Cloud KMS key is in use by a Claude Platform workspace? Anthropic's calls to the customer-managed encryption key (CMEK) show up in the cloud provider's audit log from the point when the key takes effect. On Google Cloud this needs Cloud KMS Data Access audit logs, which must be turned on because the default is off. The earlier sign, shown in the Claude Console right after the irreversible attach step, reads **Workspace settings updated.**